**Q: I'm new to Linear's API. In the app I star issues and projects so I can find them later. Can I do the same thing from code, and what is it called there?**

Starred items are called favorites in the Linear GraphQL API. The `linear-api` skill in Anthropic's claude-tag-plugins repository describes one query and two mutations for them. The query `favorites(first)` lists your starred issues, projects and other items. To star something, call `favoriteCreate`, whose input names the item by one of five ID fields:

```
favoriteCreate(input: {issueId | projectId | cycleId | labelId | documentId})
```

That means you can star an issue, a project, a cycle, a label or a document. To remove a star, call `favoriteDelete(id)`. Linear mutations expect UUIDs, so `issueId` will not accept a human-readable identifier such as `ENG-123`.